**Our gateway caps context below what the model natively handles. What should I configure in Claude Code so we stop hitting token limit errors?**

Two environment variables prevent these `400` errors from an LLM gateway, the proxy between Claude Code and the model provider. Set `CLAUDE_CODE_AUTO_COMPACT_WINDOW` to the gateway's context limit; the smallest value it allows is 100,000 tokens. Also set `CLAUDE_CODE_MAX_OUTPUT_TOKENS` to a number below the gateway model's output limit.

The settings matter because such a gateway rewrites the upstream error in its own words, for example `prompt token count of N exceeds the limit of M`. When Claude Code doesn't recognize that message as a too-long error, it doesn't compact and retry automatically.